**Worked example: pricing a Claude Mythos 5.2 workload**

A verified organization (Claude Mythos 5.2 is restricted to organizations verified through Anthropic's verification programs) plans a job of 10 million input tokens and 2 million output tokens. MTok below means one million tokens.

*Standard requests.* Input on Claude Mythos 5.2 is $8 / MTok and output is $40 / MTok. The job costs 10 × $8 = $80 for input plus 2 × $40 = $80 for output, or $160.

*Batch API.* Batch requests are half price on both input and output, so the same job comes to $40 + $40 = $80.

*Prompt caching.* Cached prompt content is billed at one rate when written and at another when read. For Claude Mythos 5.2, a 5-minute cache write is $10 / MTok, a 1-hour cache write is $16 / MTok, and a cache read is $0.20 / MTok. Suppose standard requests write a 200,000-token prefix once to the 5-minute cache and then read it 20 times:

- Write: 0.2 MTok × $10 = $2.00
- Reads: 4 MTok × $0.20 = $0.80
- Total: $2.80

Sending those 4.2 MTok as ordinary input would cost 4.2 × $8 = $33.60. A 1-hour write in place of the 5-minute one would cost 0.2 × $16 = $3.20, for a total of $4.00.

The $0.20 read rate equals 2.5% of the $8 base input price. That percentage applies to Claude Mythos 5.2, Claude Fable 5.2, Claude Mythos 5.1 and Claude Fable 5.1. Claude Opus 5.6, Opus 5.5, Sonnet 5.6 and Sonnet 5.5 charge 5%, and other models charge 10%. Because Claude Fable 5.2 is the same model at the same prices, every figure above holds for it too.